**Granting write access to a build directory and kubeconfig in the Claude Code sandbox**

For `kubectl` to update your kubeconfig and a build to write under `/tmp/build` while sandboxed, add this to `settings.json`:

```json
{
  "sandbox": {
    "filesystem": {
      "allowWrite": ["/tmp/build", "~/.kube"]
    }
  }
}
```

Each item is a path string: `/tmp/build` is absolute, and `~/.kube` resolves to `$HOME/.kube`. The key is `sandbox.filesystem.allowWrite`, and without it sandboxed commands keep only their default write access. User, project, local, and managed settings files all accept it, though project and local settings are subject to limits.